An interface that shows a "searching the web" notice needs to know when the search call starts in a streamed Claude Messages API response. The signal is a block that opens with the name `web_search`, an identifier such as `srvtoolu_014hJH82Qum7Td6UV8gDXThB` and `{}` as its input.

```json
{"type":"server_tool_use","id":"srvtoolu_014hJH82Qum7Td6UV8gDXThB","name":"web_search","input":{}}
```

That object is the `content_block` field of a `content_block_start` server-sent event. Its `type` marks the kind of block, and for a web search call the value is `server_tool_use`.